Under deadline, a lab software developer is tempted to skip the preliminaries and have Claude start coding a sample-tracking tool immediately. She sees mockups and question rounds as delay. Thariq Shihipar, a member of technical staff at Anthropic, weighs the cost differently in "A field guide to Claude Fable 5: Finding your unknowns" (July 6, 2026): "Every explainer, brainstorm, interview, prototype, and reference is a cheap way to find out what you didn't know before it gets expensive to fix." He points out that small changes in a feature or spec can cause drastically different implementations in code, and that reverting earlier changes can be harder for an agent. His recommendation is to start the next project by asking Claude to help find your unknowns, the gaps between your instructions and the real constraints of the work.